To begin updating Claude for Android by hand, a person opens the Google Play Store app and looks to the top right corner of the screen. One control there needs a tap before the later steps, which are "Manage apps & device," then "See details," and finally "Update." The control that starts this path is the profile icon.